Patching a condensed prompt after a failed eval case can fix the score without fixing the design. In the Claude Cookbook's claims agent on the Claude API (cost optimization guide, August 9, 2026), adding back a single omitted clause would have passed the eval, yet the underwriting manual contains dozens of carve-outs like it, and another claim would expose another gap. The loss enters when a long document is compressed so that a short-context decider can work without it. The guide identifies this flattening of a manual into a rule list as the point where task decomposition trades away accuracy.